**Where MCP defines how context is shared**

To pass context from a server to an AI application's client, both sides must agree on how messages are structured and what they mean. The Model Context Protocol (MCP) builds that agreement on JSON-RPC 2.0, which it uses as its RPC protocol. The schema and semantics for client-server exchange, along with the available ways of sharing context from MCP servers to MCP clients, belong to MCP's data layer protocol.